**Q: My hunch is that people get sloppier about Claude Code permission prompts the longer a session drags on. Any data on that?**

Your hunch matches what Anthropic measured. In its study of 1,053 paid testers, where one permission prompt per session was replaced with a clearly dangerous command, humans did worse as sessions got longer. They blocked about 17% of dangerous commands early in a session, and the figure dropped to about 5% after 50 or more prior prompts. Auto mode, the Claude Code setting that runs each tool call past a classifier in place of prompting, showed no such decline: its block rate stayed flat regardless of session length.